# How to move a Claude Code plugin's eval suite out of `evals/`

By default, `claude plugin eval` (Claude Code v2.1.269 or later) keeps its suite in `evals/` inside the plugin. When another tool already occupies that directory, choose a different one.

**1. Pick a valid path.** It must be relative and made of plain directory names, such as `qa` or `quality/evals`. Absolute paths and paths containing `..` aren't accepted.

**2. Record it for everyone.** Add this entry to the plugin's `plugin.json`, so that every run and every collaborator uses the directory:

```json
"experimental": { "evals": "quality/evals" }
```

**3. Or set it for a single run.** Pass `--eval-dir` to both commands:

```bash
claude plugin eval init --eval-dir quality/evals
claude plugin eval . --eval-dir quality/evals
```

The flag's directory is the one used when the manifest and the flag are both set. Cases, results, and `init` output all move to whichever directory is in effect.

**4. Watch for a rejected value.** The two methods fail differently. A bad `--eval-dir` value is an error. A bad manifest value prints a `Warning:` line, and the run carries on with `evals/`.

**5. Do a cheaper trial run.** A normal run has two arms, one with the plugin and one without. Adding `--ablation none` runs only the arm with the plugin, at half the cost:

```bash
claude plugin eval . --eval-dir quality/evals --ablation none
```

This mode reports no `W/OUT` score and no `Δ` (the difference between the arms). It also scores every grader, including those a two-arm run leaves out, so its absolute score can differ from a two-arm result.